**Every workload from one provider fails at once**

On a Thursday morning, Bilal, the on-call engineer at a travel agency, sees five unrelated services fail to exchange their identity tokens with Anthropic. Nobody edited the services, and they share only one thing: the same identity provider.

In the Claude API's workload identity federation, that provider is recorded as a federation issuer, and federation rules reference it. The `FederationIssuer` object has an `archived_at` field, either a date-time or null. If it is set, all rules referencing that issuer reject token exchange, which explains a failure across several services together.

Bilal looks at the issuer object and finds a timestamp there:

```json
{
  "name": "old-ci",
  "archived_at": "2019-12-27T18:11:19.117Z"
}
```

The companion field `archived_by_actor_id` holds the tagged ID, prefixed `user_` or `svac_`, of the actor that archived the issuer, so he knows whom to ask.